The 6-year retention period of the Compliance API Activity Feed matters to a Security posture integration that has no recorded start for its daily re-read (the once-a-day pass that normally looks back 15 days). With no start on record, the integration sets `created_at.gte` as far back as it needs. An early date does not reach changes from before recording began, though: the feed holds only Security posture changes made since it began recording these activities for the organization.